**`conversation_preferences` vs `cowork_global_instructions`: which product setting feeds each one?**

Both fields appear in records from the Compliance API user preferences endpoint, which is in beta and available only for Claude Enterprise organizations. `conversation_preferences` is the member's **Instructions for Claude** text from claude.ai. `cowork_global_instructions` is their **Global instructions** text from Cowork. A `user` object with `id` and `email_address` identifies the member:

```json
{
  "user": {
    "id": "user_01WxYzAbCdEfGhJkMnPqRsTu",
    "email_address": "priya@example.com"
  },
  "conversation_preferences": "Keep answers brief and cite sources.",
  "cowork_global_instructions": null
}
```

The two settings belong to the account rather than to an organization. Someone who is a member of several Claude Enterprise organizations therefore shows up with the same text under each of them, which matters if you merge results across organizations.